**Can I put my API key in the `env` block of launch.json?**

My dev server in the Claude Desktop Code tab needs `NODE_ENV` set, plus a secret key. It seems handy to keep both in the preview config.

**Answer:** Put `NODE_ENV` there, but not the key. In a `.claude/launch.json` configuration entry, `env` is an object that adds environment variables as key-value pairs:

```json
{
  "name": "my-app",
  "runtimeExecutable": "npm",
  "runtimeArgs": ["run", "dev"],
  "port": 3000,
  "env": { "NODE_ENV": "development" }
}
```

Secrets don't belong in `env`, because `.claude/launch.json` is committed to your repository and the key would be committed along with it. Limit the field to non-secret values, and keep the key out of this file.